A pet-boarding app's backend developer has wired up a job that copies security sign-offs from the company's Claude organization into its log system, and the only proof so far is an exit code of zero. That shows little, because an empty `data` array is a valid response from the Compliance API Activity Feed until an attestation is made or changed.

A real end-to-end test needs a real event. Someone attests to a security control, meaning they record a statement about one recommended setting or practice. The developer then runs the read loop against `GET /v1/compliance/activities`, filtered to `activity_types[]=org_security_control_attestation_updated`, and repeats it until the new activity is stored. One empty run is not a failure: Security posture activities can become queryable later than the feed's usual 1-minute indexing lag. A further run should then leave the stored activity unduplicated.